A delivery lead must decide which parts of a sprawling system to move first and hopes for a timeline chart to show executives. The Phased Sequence in the Modernization Brief, written by the code-modernization plugin's modernize-brief command, gives her an order but no timeline.

The brief has 3–6 phases. For a cross-stack rewrite they are ordered by strangler fig, which here means lowest risk and fewest dependencies first. For an uplift, a same-stack version bump, they are ordered build-graph leaf-first, so libraries come before the apps that use them; three overrides can change that uplift order.

The phases are drawn as a Mermaid `flowchart LR` showing sequence and dependencies. They are never drawn as a `gantt`, because that chart type encodes durations the plan deliberately does not claim.